**Resource ID of a mounted GitHub repository**

The resource ID identifies one GitHub repository mounted in a Claude Managed Agents session (beta), and it is distinct from the session's ID. The call that updates the repository's token requires it. Java code reads it from the session's resource listing. The index `0` below is correct only when the repository is the first listed resource.

```java
var repoResourceId = client.beta().sessions().resources()
    .list(session.id())
    .data()
    .get(0)
    .asGitHubRepository()
    .id();
```